In a robotics startup's cluster, a nightly test job calls the firmware-release tools by sending requests straight to the component that normally relays Claude's traffic. It works, which alarms the developer who finds it, because the job was never given credentials.

That component is the proxy of an MCP tunnel in Claude Enterprise: it decrypts requests arriving from Anthropic and forwards them to MCP (Model Context Protocol) servers. The proxy doesn't authenticate its caller. Any process able to reach it can reach the MCP servers behind it, and this includes callers inside the company's own network. The tunnel's TLS session doesn't prevent that, and Anthropic's restriction on tunnel access stops callers on the internet.

The protection has to sit on the servers. Requiring OAuth on the firmware-release server, and authentication on each path that a route exposes, shuts out the uncredentialed job.